Which keywords a domain ranks for in organic and paid search, which pages and countries are its top ones, and what its traffic is estimated to be worth are questions a user can bring to Claude. Traffic estimates and domain authority belong to the same group. The Claude marketplace listing for the Ubersuggest plugin calls this group domain analysis, and among that plugin's tools are `domain_keywords`, `domain_top_countries`, `domain_top_pages` and `domain_overview`.